Hamid, a network engineer, charts how much internet access his team's Anthropic-hosted environments are created with. His chart expects two or three categories, yet older entries show labels that he has never seen in recent data.

He is reading `networking_type`, the networking mode inside the `anthropic_cloud` config of environment activities in the Compliance API feed (`GET /v1/compliance/activities`). The field has five possible values: `"limited"`, `"unrestricted"`, `"unspecified"`, `"custom_only"` and `"package_managers_and_custom"`. The last two may appear on older records and are earlier forms of `limited`.

A few lines of Python fold them together:

```python
OLD_LIMITED = {"custom_only", "package_managers_and_custom"}

def mode(config):
    value = config["networking_type"]
    return "limited" if value in OLD_LIMITED else value
```

With that mapping, Hamid's chart shows three groups: limited, unrestricted and unspecified.